Claude.ai and the Claude iOS app launched in Europe in May 2024. Anthropic then brought both products to Canada in June 2024. Of these two regional launches, the European one came first and the Canadian one came second, in consecutive months of the same year.